**Q: I hit `mcp_server_name_invalid` on the Claude API beta. I just need to change the name in `mcp_servers` and resend, correct?**

Not always, because that may miss some places. The code means the model does not accept the name of an MCP server that the request names, and a request can name a server in `mcp_servers` or in an `mcp_tool_use` block. The Claude API beta reference gives the fix as: "Rename the server everywhere the request names it, then retry." If your request contains `mcp_tool_use` blocks that name the server, rename it there as well as in `mcp_servers`.

The error has HTTP status 400, and its details object is `BetaMCPServerNameInvalidErrorDetails`.